**Turning financial data into a workbook, a deck and a report**

A finance team that wants a spreadsheet model spanning several sheets, with formulas and charts, may also want slides for executives and a polished PDF report. Claude can generate all three file types through its Excel, PowerPoint and PDF Skills, whose skill IDs are `xlsx`, `pptx` and `pdf`. A worked Python example appears in the October 15, 2025 Claude Cookbook notebook on Skills for financial applications, under the use case called Financial Dashboard Creation.